**The lead pool in the Small Business plugin's CRM field mapping**

The lead pool is a row in the CRM field mapping of Anthropic's Small Business plugin (`crm-of-record.md`), and it differs by system:

- HubSpot: Contacts filtered by `lifecyclestage` = `Lead`/`MQL`.
- Salesforce: the `Lead` object with `IsConverted = false`, because a converted lead's row persists and must be excluded.
- Zoho CRM: the `Leads` module, which is a separate module and not a stage on a contact.

Monday.com has no lead object. Its board-as-CRM shape is covered in the crm-autopilot skill.